**Extracting text from `SessionMessage.message`**

The `message` dict on a `SessionMessage`, the object returned by `get_session_messages()` in the Python Claude Agent SDK (v0.1.51+), holds a `content` list of blocks. To get displayable text, keep only the blocks that are dicts with `type` equal to `"text"` and join them. For some messages this produces an empty string.

```python
from claude_agent_sdk import get_session_messages

for m in get_session_messages(session_id, directory="/path/to/project"):
    text_parts = [
        b.get("text", "")
        for b in m.message.get("content", [])
        if isinstance(b, dict) and b.get("type") == "text"
    ]
    text = " ".join(text_parts).strip()
    print(f"[{m.type:>9}] {text[:100]}")
```